The `/plugin-dev:create-plugin` workflow in Anthropic's plugin-dev plugin applies seven best practices to Claude Code plugins. Skill descriptions use the third person, skill bodies use the imperative form, and skill instructions are written for Claude rather than to the user. Trigger phrases should be strong. `${CLAUDE_PLUGIN_ROOT}` is used for portability. Progressive disclosure keeps skills lean, with references and examples alongside. Design is security-first, meaning HTTPS and no hardcoded credentials.